**There's no "Managed settings (remote)" row in my Claude Code `/status`. That means our Enterprise Admin Console settings failed to load, right?**

No. The **Managed settings (remote)** row shows up only when Claude Code has something to tell you, so its absence isn't a sign of failure. When the row does appear, it can report the cause of a problem, list the settings in your JSON that Claude Code ignored, and name which settings that run commands it took from your JSON. It also says when **Allow local MCP servers** is off, and if your connection `isn't used`, it gives the reason. To confirm that the console settings loaded, check that the **Setting sources** row includes `Enterprise managed settings (remote)`.